**`VideoProcessor` use cases**

`VideoProcessor`, the Zoom Video SDK for Web class that modifies video frames before transmission, has five use cases listed in the Zoom plugin's Video SDK Web reference (anthropics/knowledge-work-plugins). Face detection covers bounding boxes and landmarks. AR effects include glasses, hats and masks. Beauty filters do skin smoothing and color correction. Overlays add text, logos and watermarks. Real-time translation combines OCR with a translation overlay.